**Code review: a per-group artifact export**

A bash script exports artifact counts per RBAC group from the Claude API's Get Artifact Activity endpoint:

```bash
curl -G https://api.anthropic.com/v1/organizations/analytics/artifacts \
    -H 'anthropic-version: 2026-10-21' \
    -H "Authorization: Bearer $ANTHROPIC_API_KEY" \
    -d 'date=2026-09-01' \
    -d 'group_by[]=rbac_group_id' \
  | jq -r '.data[] | [.rbac_group_name, .user_id, .artifacts_created_count] | @csv'
```

**Rows can go missing.** `group_by[]` multiplies the (`artifact_type`, `is_shared`) cube, and grouped queries paginate. With no `limit`, the page size is the default of 100. The script ignores `next_page`, so it drops everything after the first page. Raise `limit` (1 to 1000) and keep requesting while a cursor comes back:

```bash
curl -G https://api.anthropic.com/v1/organizations/analytics/artifacts \
    -H 'anthropic-version: 2026-10-21' \
    -H "Authorization: Bearer $ANTHROPIC_API_KEY" \
    -d 'date=2026-09-01' \
    -d 'group_by[]=rbac_group_id' \
    -d 'limit=1000' \
    --data-urlencode "page=$NEXT_PAGE"
```

Here `$NEXT_PAGE` holds the previous response's `next_page` value, an opaque cursor to pass back unchanged. Send `page` only together with `group_by[]`, because the ungrouped cube is never paginated.

**The key column is wrong.** `rbac_group_name` is null when a group has been deleted or its name could not be resolved. Key the export on `rbac_group_id`, which stays stable, and keep the name as a label.

**`user_id` will be empty.** The fields `product`, `user_id` and `rbac_group_id` appear only when the request grouped by that dimension. Either add `group_by[]=user_id` or remove the column.

**The rows do not sum to a total.** Grouping by `rbac_group_id` credits a user to every group they held at any time that UTC day, so a member of two groups is counted under both.